A dog walking app checks conditions before suggesting a route. Its developer prints the whole Claude response, converts it to a string, and cuts out the city with a regular expression that keeps breaking.

With the Anthropic Python SDK, no string cutting is needed. When Claude calls a developer-defined tool, `response.content` includes a `tool_use` block with three useful attributes: `tool_use.name` is the tool, `tool_use.input` holds the arguments, and `tool_use.id` identifies the call for the later `tool_result`.

```python
tool_use = next(block for block in response.content if block.type == "tool_use")
print(f"Claude called {tool_use.name} with {json.dumps(tool_use.input)}")
```

In Anthropic's example, `claude-opus-5-6` was given a `get_weather` tool and asked "What's the weather in San Francisco?". The print statement produced:

```text
Claude called get_weather with {"location": "San Francisco, CA"}
```

The app passes that `location` value to its own weather lookup.